**`type`, `prefix` and the location setting of `secret_store`**

`type` and `prefix` appear in every `secret_store` block of a self-hosted Claude Managed Agents server. The first selects the secret manager, and the second is the name prefix reserved for the server's secrets. A further setting says where the secret manager is, and its name depends on the type:

| `type` | Location setting | Example `prefix` |
|---|---|---|
| `aws_secrets_manager` | `region` | `cma-server/prod/` |
| `gcp_secret_manager` | `project` | `cma-server-prod--` |
| `azure_key_vault` | `vault_url` | `cma-server-prod--` |
| `hashicorp_vault` | `address` | `cma-server/prod/` |

`project` takes the Google Cloud project ID, not the project number.